Priya runs observability for a logistics company that deploys Claude Desktop on 3P, the third-party deployment of the desktop app. Her OpenTelemetry collector is ready, and she wants traces from Claude Desktop in it so she can read them next to traces from her other services.

The managed-configuration key for this is `otlpTracesEnabled`, shown in the app as "Export traces". It is a boolean, available since version 1.22209.0, and setting it to `true` makes Claude Desktop also export OpenTelemetry traces to her collector. She can set it in an MDM (device management) profile or the local configuration file, or return it from a bootstrap server.

The key has no effect without `otlpEndpoint`. If Priya sets `otlpTracesEnabled` to `true` and leaves `otlpEndpoint` unset, the trace setting does nothing, so she needs both keys in place.